`mcpdod.log` is where the `mcpdo` daemon of MCP Inspector v2 records startup failures and the secret-store warning. The daemon, `mcpdod`, runs in the background to keep MCP connections open between commands, and its stderr goes to this file in the daemon directory. That directory is `MCP_INSPECTOR_DAEMON_DIR` if set, then `MCP_STORAGE_DIR`, then `~/.mcp-inspector`. The log is recreated on every start, so it reflects the most recent launch.